Your bucket is not the sole place where Safety Cases leave a trace in the Enterprise Frontier Safeguards beta. No matter which destination they're delivered to, Anthropic also maintains a record that covers them along with Safety Notices and your Safety Case Responses. Prompts and responses are absent from it, and authorized Anthropic personnel can read it. This is Anthropic's record of Safety Correspondence, the collective name for those three items.